**`match.audience`**

`match.audience` is a string condition on an Anthropic federation rule, read-only on the `anthropic_federation_rule` Terraform data source. It is an exact match against the `aud` (audience) claim of the JWT, and when `aud` is an array, any element may match. Omitting the field does not remove the check: the JWT's `aud` must still equal Anthropic's expected audience for the issuer. Setting the field overrides that default.